`message_delta` is the event where a Claude Messages API stream handler learns about a streaming refusal, which is a stop by a safety classifier. The event reports `stop_reason` `"refusal"` near the very end of the stream, and `message_stop` comes after it. Nothing earlier gives the stop reason. The API sends no error event for this case and closes the stream in the normal way, so error-handling code never fires. The handler has to read the stop reason explicitly.